Newly hired at a pet-food subscription company, Tomás is asked to let the GitHub Actions jobs that draft product blurbs sign in to the Claude API. He expects to hunt through many settings screens and build the pieces one by one.

A wizard in the Claude Console handles this for Workload Identity Federation (WIF), which exchanges a GitHub identity token for a short-lived Anthropic access token. He opens the Workload identity page (`platform.claude.com/keys/workload-identity`), clicks **Connect workload** and picks the **GitHub Actions** tile. The wizard then guides him through three resources and creates them:

- a federation issuer, which registers GitHub's token issuer
- a service account, which the rule targets
- a federation rule, which decides the workflow runs that can authenticate

Tomás should check his access first: he needs permission to create service accounts, federation issuers and federation rules in the company's Anthropic organization.